**Am I right that Legora builds on Claude rather than offering its own underlying model, and what did it think of Opus 4.7?**

That matches how Legora described the division of work: "Anthropic builds the underlying intelligence; Legora turns it into production-ready systems." Legora said it embeds Claude into workflows, safeguards and interfaces that lawyers can trust in practice. On Claude Opus 4.7, its statement on Anthropic's Claude for legal teams page called the model a step forward in reasoning for complex legal work. It listed three gains: stronger consistency across long documents, better handling of nuanced instructions, and improved reliability in high-stakes workflows.